Spinners, shimmer, and similar animations in Claude Code can be cut back or dropped for someone who wants less movement on screen. This doesn't require screen reader mode, the feature meant for tools like VoiceOver and NVDA. The option to use is the `prefersReducedMotion` setting, turned on with the value `true`:

```json
{
  "prefersReducedMotion": true
}
```